**Why is there already an account number in the Connect storage dialog, and am I stuck with it?**

When you connect your own bucket (customer-owned storage) for Enterprise Frontier Safeguards, a beta feature, on Claude Platform on AWS, the Claude Console pre-fills **AWS account ID** in the **Connect storage** dialog. The value is the ID of the AWS account where you signed up. It's a starting value, and you can edit it: to create the bucket in a different AWS account, replace the ID with that account's ID.

Whichever account you choose, workspaces can use the bucket only after **Test setup** passes. Get a passing test before you move on to selecting the bucket for a workspace.